Zoom's Server-to-Server (S2S) OAuth and Chatbot flows run with no user interaction, according to the OAuth flows guide of the Zoom plugin in Anthropic's knowledge-work-plugins repository. The other two flows involve a person. In User OAuth, the user acts in a browser. In Device Flow, the user acts on a separate device. The guide calls the first pair two-legged, because the app acts on its own, and the second pair three-legged, because the user authorizes the app.